A two-person startup sells a help assistant for dental office software. Each question from a receptionist goes to the Claude API together with the same long block of detailed instructions. Tomás, the developer, notices that he pays for that identical block again and again, and that replies feel slow.

Prompt caching in the Claude API addresses both complaints. It caches prompt context, meaning the material sent along with the question, and reuses it on later requests. The benefits are cost savings and faster responses. The repeated block of instructions is the part of Tomás's prompt that he would cache and reuse.

For a worked example, he turns to the Claude Cookbook recipe "Prompt caching through the Claude API". Alex Albert wrote it, it was published in August 2024, and it is listed under the Responses category at platform.claude.com/cookbook.